**Claude Code and Claude Cowork in Claude for Government Desktop**

On July 7, 2026, Anthropic announced that Claude Code and Claude Cowork were available in public beta in Claude for Government Desktop. The government application is built on the same application that commercial customers use. It is delivered through an environment authorized at the High level of FedRAMP, the Federal Risk and Authorization Management Program.

The two products address different kinds of agency work. According to Anthropic, Claude Code lets public sector teams build and modernize the software systems that underpin public services. Claude Cowork works directly with files on the desktop, and agency staff can delegate four named kinds of task to Claude through it: memo creation, reviews of RFPs (requests for proposals), casework and decks.

Storage and processing happen in separate places. Conversation history is stored locally, on the device that the agency manages. Inference, the step in which the model processes a request and produces its response, runs inside a FedRAMP High authorized environment.

Anthropic also made a statement about release timing: it says that agencies get new capabilities on the same cadence as its commercial users.

The desktop application reaches staff machines through standard agency MDM (mobile device management) platforms, which are the tools that agencies use to deploy software to managed devices.